Logging refusals from the Claude API involves two fields of the response message in the beta Rust SDK. One says that the refusal happened, and the other carries the details worth recording. The check is a match of `message.stop_reason` against `Some(StopReason::Refusal)`, with `StopReason` imported from `anthropic::types::messages`, and the details come from `message.stop_details`.

```rust
if let Some(StopReason::Refusal) = message.stop_reason {
    eprintln!("Refused: {:?}", message.stop_details);
}
```